Check-ins are the four points where, according to the support-desk runbook of anthropics/single-agent-loop-kit, Claude Code stops and waits while running the runbook's prompt. After the audit it gives a verdict with evidence for each subagent. Before the paid run it gives the eval, the number of conversations and a token estimate. After the baseline it reports the score, tokens used against the estimate, why failing tasks failed, and subagent chains the eval has no task for. After the fold it shows before and after numbers and every changed task. Each has three parts: findings, a recommendation with its reason, and one question.